**`agent.message` checks in Go, PHP, Ruby, and Java**

`agent.message` is the type value of an agent message event in Claude Managed Agents (beta). In the SDK versions for API version `2026-10-21`, the single-member enum that held it is gone, so each language compares against the value itself.

Go v2:

```go
switch event.Type {
case "agent.message":
}
```

PHP:

```php
$event->type === 'agent.message';
```

Ruby v2 uses a symbol:

```ruby
event.type == :"agent.message"
```

Java v3 compares `JsonValue` objects:

```java
if (message._type().equals(JsonValue.from("agent.message"))) {}
```